Users make mistakes, and a Claude Code slash command distributed through a marketplace should anticipate those mistakes and handle them; the plugin-dev plugin's command-development skill calls this being forgiving. The same command should give clear errors, come with good defaults and have excellent docs, which the skill calls being helpful. Both principles belong to the Distribution Design group in the skill's reference file `marketplace-considerations.md`.